A plant nursery's web shop has Claude write care cards for 5,000 plants in one asynchronous job. The developer pairs the output with the plant list using `zip()`, and a cactus ends up telling customers to water it daily.

Position is the wrong key. The Message Batches API, which processes many Messages requests asynchronously, can return results in any order, so the second request's result may come back ahead of the first. Each request carries a unique `custom_id`, and its result repeats that value. Always join on it, as this Python does:

```python
import anthropic

client = anthropic.Anthropic()
care_cards = {}

for result in client.messages.batches.results("msgbatch_01HkcTjaV5uDC8jWR4ZsDV8d"):
    if result.result.type == "succeeded":
        care_cards[result.custom_id] = result.result.message
```

An ID such as `plant-101` works, since a `custom_id` allows 1 to 64 letters, digits, hyphens and underscores.